# Lab: Print an Inventory of Your Claude Tag Bundles in Python

**Goal.** Produce a list of every Bundle in the organization, then inspect one. A Bundle is a named set of access that Claude uses in the Slack channels or workspaces where it is attached.

**Requirements.** You need a Claude Enterprise organization, since no other organization can use the Claude Tag API, which is in beta under the header `experimental-claude-tag-2026-10-21`. `ANTHROPIC_API_KEY` must hold an Enterprise Admin API key. This lab only reads, so `read:claude_tag` is the scope it uses; `write:claude_tag` is for making changes.

**Part 1: list.**

```python
import anthropic

client = anthropic.Anthropic()

for bundle in client.beta.organization.claude_tag.bundles.list():
    print(f"{bundle.id}: {bundle.display_name}")
```

The most recently created Bundle prints first. No paging code is needed, because the Python SDK's `for` loop requests more pages as it goes. On the wire, a page looks like this:

```json
{
  "data": [
    {
      "type": "bundle",
      "id": "capp_011CZkZjLP1cWxj5EtMmdgbq",
      "display_name": "Support tools",
      "description": "Issue tracker and the support runbooks repository.",
      "instructions": "Check the support runbooks before you answer a customer question.",
      "created_at": "2026-09-12T08:15:30Z",
      "updated_at": "2026-09-30T13:02:47Z"
    }
  ],
  "next_page": null
}
```

**Part 2: read one.** Copy an ID from the output and pass it to `retrieve`:

```python
bundle = client.beta.organization.claude_tag.bundles.retrieve(
    "capp_011CZkZjLP1cWxj5EtMmdgbq"
)

print(bundle.display_name)
```

**Check your work.** For the Bundle shown above, Part 2 prints `Support tools`. Find all seven fields in the sample object: `type`, which is `"bundle"`, then `id`, `display_name`, `description`, `instructions`, `created_at`, and `updated_at`. The Bundles sit in `data`, and `next_page` is `null` in this sample.